Rollup mode, enabled by `starting_date` on the Claude API's beta Get Connector Usage endpoint (`GET /v1/organizations/analytics/connectors`; Claude Enterprise plan, `read:analytics` scope), aggregates a date range into one row per entity. Addable counters are summed across days. A distinct count is never summed where summing could double-count. Depending on the field, its range value is recomputed exactly over the window, approximated with typical error under 2%, or null. Creation-event counts are the exception: their per-day values cannot overlap, so a per-day sum is used and is itself exact.